**Missing or rejected bearer token in the Zoom plugin**

If Zoom's MCP endpoint receives no bearer token, or refuses the one it receives, the remedy is to set `ZOOM_MCP_ACCESS_TOKEN` and afterwards either restart Claude or re-enable the plugin. The Zoom plugin's `zoom-mcp` skill, in Anthropic's knowledge-work-plugins repository, gives this fix in its error reference, where the condition shows up as `401 Unauthorized`.

```bash
export ZOOM_MCP_ACCESS_TOKEN="your_zoom_user_oauth_access_token"
```